**Do in-flight dynamic workflows rerun after restoring a backup?**

*Some workflow runs were mid-execution when I backed up self-hosted Claude Managed Agents, and they've finished since. How do I stop them from doing their work twice?*

Your concern is valid for backups taken on release 0.20.0 or later. When the server starts on the restored database, it resumes each dynamic workflow run that was still open at backup time, which means a run can perform its actions again.

End any run that must not go on, and do it before starting a server. The tool for this is `cma-server sched`, which you use to list runs and end them while no server is running. The newer release's archive includes instructions for its usage. Backups from releases before 0.20.0 don't need this step.